# Keys and on-screen actions added in Claude Code 2.1.334

This reference lists the keystrokes and buttons that Claude Code 2.1.334 introduced or gave a new role.

**↓ in `/model`.** A model list with more than 25 entries now shows a search box that matches on names and on model IDs. Pressing ↓ is how you get to `s` and the number keys.

**Esc in a mod's pane.** Mods gained two options, `placement: "full"` and `autoFocus` on `Client`. They let a mod's pane fill the terminal in fullscreen mode, with the `Client` receiving keys from the start. The pane stays that way until you press Esc.

**Ctrl+Shift+Enter in VS Code.** On macOS the combination is Cmd+Shift+Enter. It gives the "allow more" answer of a permission prompt where the extension used to ask for a click.

**Buttons and commands in the VS Code new look.** The new look is one of the extension's interfaces, and it gained these actions:

- A queued message can be handled with Remove, Edit or Send now.
- A reply that failed on a server error, an overload or a lost connection has a Try again button under it.
- Text selected in a reply offers Quote and Side question.
- Mermaid diagrams appear in Claude's replies, and Show source displays their text.
- A waiting session is labeled "Needs input" in session history.
- The command menu includes "Turn off new look…".